**Q: How does Claude Code Action decide whether to answer a comment or run a scripted task? Is there a setting for that?**

The choice is automatic. Claude Code Action (GitHub repository anthropics/claude-code-action) has two modes. Tag mode is the one in which Claude responds to `@claude` mentions on issues and pull requests. Agent mode is the one in which Claude runs a task supplied through the `prompt` input.

The function `detectMode()` in `src/modes/detector.ts` picks between them and returns the mode name, "tag" or "agent". When a workflow provides `prompt`, the run is agent mode. When a comment or issue event containing `@claude` triggers the run, it is tag mode.